Settings > Usage is where a Claude Ultra subscriber can check whether their account is verified. The item to look for is the Current session bar: if it does not appear, the account is verified. Verified Ultra accounts have no five-hour limit, while accounts not yet verified are subject to a temporary limit.